The Zoom plugin's general skill runbook, a preflight checklist in Anthropic's knowledge-work-plugins repository, covers OAuth in its second step, "Confirm Required Credentials". It names two OAuth models for a Zoom integration, User OAuth and Server-to-Server OAuth, and says the selection between them should be validated before implementation. In the same step it asks that the required scopes be documented in each use-case.